**Somebody archived the vault that our deployment uses. What happens to the deployment, and what do we have to do?**

An archived or deleted vault or environment is the kind of failure that retrying can't fix. When a run of an `anthropic_beta_deployment` fails that way, the API pauses the deployment. In the Anthropic Terraform provider, you can see this in two places: the read-only `status` attribute shows `paused`, and `paused_reason` gives the cause.

Recovery takes two steps, in order. First fix the underlying problem, which here is the archived vault. Then unpause the deployment yourself. Terraform doesn't resume a paused deployment, and because `status` is read-only, you can't set it in your configuration to bring the deployment back.